To narrow a Claude Enterprise organization's connector list, pick the optional query parameter that matches the question. For a window of time, combine RFC 3339 bounds from `created_at[gte]`, `created_at[gt]`, `created_at[lte]` and `created_at[lt]`. For connectors added from specific directory listings, pass their `mcpd_`-prefixed IDs, up to 100 of them, in `directory_connector_ids[]`. For switched-on or switched-off connectors, set the boolean `enabled`. For how a connector was added, set `installation_source` to `custom` or `directory`. All of these belong to List Connectors, `GET /v1/organizations/connectors`, in the beta Claude Connectors API.